**Sending prompt text, responses, or tool inputs to a collector**

To have Cowork monitoring events include user prompt text, model response text, or tool inputs alongside metadata, an administrator on a Team or Enterprise plan has two controls. A per-device choice is made by deploying a managed configuration key (a device policy) named `otlpContentCapture` to every user's device. An organization-wide choice is made a single time in **Organization settings > Data and privacy** with the **Content capture** checkboxes, which some organizations don't see yet.